**Looking for an attach method under `external_keys` in the Python SDK to link my encryption key to a workspace. Where is it?**

Attaching is done from the workspace side. In the Claude Platform Admin API, you attach a customer-managed encryption key (CMEK) by updating the workspace with the external key ID:

```python
client = anthropic.Anthropic()

workspace = client.organization.workspaces.update(
    "<workspace-id>", external_key_id="ekey_<id>"
)

print(f"external_key_id: {workspace.external_key_id}")
```

The workspace ID starts with `wrkspc_`, and `ekey_<id>` is the ID returned when you created the external key. To confirm the result, read `external_key_id` in the response, which shows the attached key's ID. Check both IDs before running this, because attaching a key can't be undone.